A claim chart built from baseline element lists should show which template it started from, which pattern jury instruction or statute was consulted, and what was changed for the jurisdiction. That record goes on a sheet named `_elements`. It is the last step of a routine in which Claude selects the template matching the pleaded count, checks with the user whether the local pattern instruction adds, drops, or rewords any element, and makes any needed edits ahead of mapping. The routine appears in `element-templates.md`, used by the claim-chart skill in Anthropic's claude-for-legal repository.